A solutions architect has a dozen disconnected security tools and a proposal on her desk to bolt an AI feature onto each one. She wants to hear the opposing view before she signs off. Kai, a cybersecurity startup built on Claude, was founded on that opposing view.

Its founding bet, as told in the Kai case study on claude.com, was that defending against AI-enabled attacks required collapsing and replacing the fragmented stack of security tools instead of adding AI on top of it. Co-founder and CTO Damiano Bolzoni gave the reasoning: "When the foundation is fragmented, AI makes fragments faster. It does not close the gaps between them." He also noted that Kai carried no pre-AI architecture decisions. "For us, there was no before," he said. "Kai was conceived and built at a moment when Claude and frontier models already existed."